**The names have "AWS" and "Google Cloud" in them, so with Claude Platform on AWS or Claude Models on Google Cloud, our chats stay with Amazon or Google, don't they?**

They don't. When Claude Desktop on third-party (3P), the mode that routes inference through a provider you configure, uses Claude Platform on AWS or Claude Models on Google Cloud (Anthropic managed), your users' conversations are sent to Anthropic. Anthropic's Commercial Terms of Service govern them. These two providers are easy to confuse with Amazon Bedrock and Google Cloud's Agent Platform, where data handling is governed by Amazon Bedrock and Google Cloud respectively. Check the exact provider name in your plan, because it decides who receives the conversation content.